When the judge in a `/math-proof:siege` run (math-proof plugin) splices or quotes text from a worker's finished result file, it has to drop the file's last line, which is bookkeeping and carries no mathematical content. All finished result files end that way. The plan brief shows the line to be omitted as follows:

```
=== END OF ANSWER … ===
```